**My Apple silicon Mac is still on macOS 13, and I can't find "Run directly on this Mac" for Claude Science anywhere. Am I missing a menu?**

You aren't. The switch is absent when an Apple silicon Mac can't run the virtual machine that Claude Science uses by default, and macOS 13 is one such case. With Claude desktop app version 19.39161 or later, the chat offers to run code directly on the Mac instead. Running directly leaves your files less protected than in the virtual machine.

If you accept and later change your mind, turn off **Let Claude Science run code on this computer** to undo the choice.

If code doesn't run on macOS 13, update to macOS 14 or later, which lets you use the virtual machine.